Hive inspections at a beekeeping cooperative happen about every ten days, and an agent session compiles each round into charts. More than once, the developer has come back to find the previous round's charts missing and has started re-uploading raw notes every time.

The cooperative runs self-hosted Claude Managed Agents on Docker Compose, where a session's `/workspace` volume, the storage for its working files, has an idle limit. The default is 7 days, which is shorter than the inspection cycle, and a check that runs hourly or at a restart can delete a volume past that limit.

The limit is set by `CMA_SANDBOX_WORKSPACE_KEEP` in the `.env` file, so the developer changes that setting to cover the gap between rounds. This variable belongs to Docker Compose. Kubernetes deployments use `dispatcher.retentionDays` instead.